The All tab in organization plugins browses and searches every configured plugin marketplace at once. Claude Desktop v1.21459.0 (2026-07-14) added it for third-party (3P) deployments. The same release labeled each plugin with the marketplace it comes from, so that plugins can be filtered by marketplace when more than one is configured.